**`/System/Volumes/Data/mnt/memory`: the macOS home of agent memory**

`/System/Volumes/Data/mnt/memory` is the directory you create on a macOS host that runs a Claude Managed Agents self-hosted worker with memory stores (beta). It sits on the data volume, which is writable. A line in `/etc/synthetic.conf` then has macOS create `/mnt` as a symbolic link to `/System/Volumes/Data/mnt`. The detour exists because the root volume is read-only. These steps need administrator rights, and Anthropic has tested them on macOS 26.7.1 with the `ant` CLI worker.